# Pairing session: getting a worker authorized on AWS

Two engineers are setting up a self-hosted sandbox for Claude Managed Agents (beta) on Claude Platform on AWS. The worker is their own process that picks up sessions and executes the agent's tool calls.

**Tomás:** I generated an environment key in the Claude Console. I export it on the host and we're done?

**Ingrid:** That's the Claude API path. On Claude Platform on AWS, a Console environment key doesn't work. It's the same on Claude Models on Google Cloud (Anthropic managed): the worker presents the cloud platform's credentials.

**Tomás:** Which credentials does AWS take?

**Ingrid:** There are two options. The worker can use AWS IAM with SigV4, or an API key generated in the AWS Console.

**Tomás:** And permissions?

**Ingrid:** Take the IAM principal that the worker runs as and attach the `AnthropicSelfHostedEnvironmentAccess` managed policy to it.

**Tomás:** Attached. Is that everything?

**Ingrid:** No. The same principal also needs two AWS Security Token Service actions, `sts:GetWebIdentityToken` and `sts:TagGetWebIdentityToken`. We grant both, and we do it in a policy of our own.

**Tomás:** So the principal carries the managed policy plus one that we author. What about my laptop, where I create sessions and check the queue? I still have a Claude API key there.

**Ingrid:** That changes too. When you use Managed Agents through this platform, the calls from your own machine use the platform's credentials in place of a Claude API key.